**Q: I have three plugin ZIP files and no Git repo. What are the steps to get them into my Claude organization?**

Create a manual marketplace, which is filled by uploading files. On a Team or Enterprise plan with Cowork and Skills enabled, work from Organization settings > Plugins & skills:

1. Click "Add," then select "Upload a plugin."
2. Use "Upload to a new marketplace," which is auto-selected the first time you set one up. For later uploads you can choose "Add to an existing marketplace."
3. Enter a name for the marketplace.
4. Drag your files in, or click the upload prompt and select a file. Repeat for each plugin.
5. Click "Upload."

Each file must be a valid .zip under 200 MB.